# MCP Server Cards: Discovery Before Connection

A Model Context Protocol (MCP) client that wants to use a remote server first needs to know where that server is. MCP has a runtime discovery mechanism, the `server/discover` RPC, but it becomes available only after the client already knows where to connect. Clients therefore need an out-of-band way to find remote servers before they choose or open a transport.

SEP-2127, a proposal created on 2026-01-21 that reached Final status, introduced MCP Server Cards for this purpose. A Server Card is a structured metadata document in a standardized, self-contained format that describes an MCP server. From it, a client can automatically learn the available transports, the protocol versions and the connection guidance without establishing a connection.

The proposal named three pain points. Users had to configure a transport URL by hand for each server, with no standardized discovery mechanism. Clients could not automatically discover which MCP servers were available on a domain, which prevented registry crawling and service auto-detection. Runtime discovery required a configured transport and a live connection, so it could not support domain crawling, indexing or pre-connection configuration.

Static cards enable three use cases in response:

- **Autoconfiguration.** An IDE extension that is pointed at a domain can configure itself, which eliminates manual setup.
- **Automated discovery.** Clients and registries can crawl domains for available MCP servers and build ecosystem-wide server indexes.
- **Reduced latency.** A client can display server information and metadata without opening each advertised endpoint.